**Five tool calls, anywhere from zero to five notes**

A response from Claude Fable 5 with five tool calls could have a note ahead of each one, ahead of only some, or ahead of none, but never two notes for the same call. Having interleaved thinking in the response does not rule the notes out, and its absence does not either. These optional notes, capped at 1 per tool call on all supported models, are progress updates, a Claude API beta returned as `thinking` blocks.